`Think the problem through before you answer.` and `xhigh` effort are the two accuracy levers for Claude Sonnet 5.5 on reasoning tasks that use structured outputs (schema-matched JSON replies). Both assume adaptive thinking. The first is a sentence appended as the final line of the system prompt:

```text
Think the problem through before you answer.
```

It makes the model think before answering more often. The second is an effort setting: `xhigh` gives the highest accuracy on these tasks with or without the line, and consumes more output tokens than `high`.